Patient encounters and discharges from October 1, 2025 through September 30, 2026 are coded under one annual edition of ICD-10. That edition added 487 diagnosis codes, deleted 28 and revised 38, for a total of over 550 diagnosis code changes. It is the FY 2026 release, and it is the one available in Claude through the ICD-10 connector.